**Questions and answers about Cresta Conductor**

*What does it mean that Conductor is a meta-agent?*
Conductor, made by the customer experience (CX) company Cresta, is an agent that helps build other agents. Anthropic's October 5, 2026 profile describes it as a self-improving meta-agent built on established best practices for CX agent development.

*How does it improve over time?*
Builders use Conductor to turn what they learned from an agent build into a reusable memory artifact. The artifact records patterns, business rules, and evaluation approaches, and it can be shared with the rest of the team as a skill so that others build from the same practices. After an agent launches, its production interactions, workflow outcomes, and feedback serve as new signals for the next improvement.

*Was it always a customer product?*
No. The early version, built using Claude Sonnet and Claude Opus, helped Cresta's internal teams support customer deployments. Whether customers could use it to build agents directly within the platform was then an open question.

*What does the Claude Agent SDK do in it?*
The SDK is the general-purpose execution harness underneath. It manages gathering context, calling tools, and writing and running code, and it adapts based on results. Conductor is the CX-specific control plane above it. It contributes Cresta's CX workflows, tools, and domain context, and it governs every agent run through policy, observability, verification, and feedback-driven improvement.

*Why did Cresta build on the SDK?*
Xiangru Chen, Cresta's VP of Engineering, said Anthropic provides "a strong, general-purpose foundation for agentic software development," which lets Cresta direct its engineering investment to where it creates the most durable customer value.